**The harness-integrity gate is a change detector**

The harness-integrity gate in the eval scaffold for `/claude-api hillclimb`, the loop that improves Claude-powered apps, detects changes to harness files by comparing hashes. It is layered on top of the loop's security boundary and does not form a second one. An agent that can already write anywhere the user can write is beyond its power to stop. That protection comes from the scope of the allowlist entry, the session approval covering the one eval runner command.